**Questions and answers: planning for size, time, and failure in multiagent sessions**

These answers apply to Claude Managed Agents (beta, header `managed-agents-2026-04-01`) with the `multiagent_20261001` type, which isn't available on Amazon Bedrock. A workflow run is a background program, written by the agent, that runs many agents. An advisor is a model that the primary thread consults for guidance.

**Should every task become a workflow run?**
No, since each agent in a run consumes tokens. State in the system prompt which tasks deserve a run and which don't. A contract reviewer might be told to start a run for more than a few contracts, reading them in parallel and combining findings, and to review one or two itself.

**How do I ask for a second look at the results?**
Describe the split. Assign one agent per contract, then have a second agent review all of them, not only those with findings, looking for what the first missed. Say that work failing the review gets redone and reviewed again.

**What if one agent in the run can't read its contract?**
Give an instruction such as: "One agent failing must not fail the run. If an agent fails to read a contract, list that contract as not covered. When the run ends, tell me which contracts weren't covered."

**Can I bound the duration?**
A prompt line covers it: "Give the run a one-hour time limit."

**What happens to the turn when an advisor consultation fails?**
It goes on. A failed or interrupted consultation never fails the agent's turn; the agent sees a generic notice and continues. To drop a single consultation, send `user.interrupt` with the advisor thread's `session_thread_id`. A session-level `user.interrupt` sent mid-consultation terminates the advisor thread without delivering advice.